**Q: We already pin versions and require two reviewers on manifest changes. What's different about dependencies once agents are writing code?**

Speed is one difference, and the way extensions work is another. Anthropic's enterprise guide to securing coding agents, dated November 23, 2026, says agents add both vetted and unvetted dependencies faster than manual processes, and that extensions instruct the agent the moment they connect.

The guide's example is asking an agent to add JSON schema validation. The agent will find a package, add the latest version, and have working code in minutes. That speed can be a risk if agents aren't pointed in the right direction. More broadly, agentic coding accelerates how quickly dependencies are added and configuration changes are made.